So that a user can see the scale and state of a newly built compliance tracker, a short recap follows initialisation. It gives the number of entities, total jurisdictions and filings tracked, then tallies how many filings are current, due soon (meaning the next 90 days), overdue, or unknown, with the unknown ones marked for confirmation with the registered agent. The recap ends by pointing to `/corporate-legal:entity-compliance --report` to see what's due. This summary is specified by the entity-compliance skill in the corporate-legal plugin of `anthropics/claude-for-legal`.